An operations analyst keeps a folder of scripts she wrote over two years and worries that an AI coding tool would ignore them and hand her code that doesn't match. She also has to argue against buying yet another subscription. Blake Umlauf, GTM (go-to-market) Engineer at OpusClip, spoke to both points in Anthropic's case study. "Claude Code made more sense for us than buying more software," he said. "For a small team like ours, it lets us move quickly and build lightweight tools, creating workflows that fit the way we work." On existing code, Umlauf reported: "It actually read my existing scripts before writing new ones. It behaved like a teammate who'd read the repo, not a stranger pasting snippets." For him, that handling of existing code was what made Claude Code work as a building tool.